Noah's real-estate listings connector fails for agents on claude.ai with "Authorization with the MCP server failed," yet his logs show each token being issued successfully. He notices that the handler does several slow lookups first and finishes about 14 seconds after the request arrives.

The delay explains the failure. Claude waits up to 10 seconds for the `/token` response, the OAuth step in which the authorization server returns the access token for an MCP connector. If no response bytes arrive in that window, the flow fails, even if the server eventually issues the token. A success entry in his logs therefore doesn't show that Claude received it in time.

Noah should check the end-to-end latency of the token handler and of any proxy or gateway in front of it, then cut the total so the response begins within 10 seconds.